Pooled group budgets in Claude Enterprise give a group one shared monthly budget, but member limits still work as a guardrail against unusually high individual use. Every request counts against both the group budget and the member limit, and a member stops at whichever runs out first. Someone who hits a limit can request more from inside Claude, and the request goes to admins for review. Anthropic described these rules in October 2026.